# Timeline: what a scheduled `anthropic_beta_deployment` reports over its life

The `anthropic_beta_deployment` resource in the Anthropic Terraform provider defines a deployment, a configured instance of an agent with an optional cron schedule. Its read-only attributes change as the deployment moves through these stages.

**Active, before any scheduled run has completed.** The list `schedule.cron.upcoming_runs_at` holds up to 5 timestamps of coming cron occurrences. At this stage `schedule.cron.last_run_at` is null, and it stays null until a scheduled run completes.

**A listed time arrives.** Every fire is shifted by a small jitter, a time offset set per schedule. The run therefore begins at its listed time or shortly afterwards.

**A scheduled run has completed.** Now `last_run_at` has a value, which is the time the most recent scheduled run actually started.

**A manual run takes place.** Nothing changes in `last_run_at`, because manual runs do not update it.

**The deployment is paused.** The `upcoming_runs_at` list is still non-empty, and it shows what the schedule would do if the deployment were unpaused. The read-only `paused_reason` attribute has two nested read-only attributes, `error` and `manual`, and the failed run's error is held at `paused_reason.error.error`.

**The deployment is archived.** With `archived_at` set, `upcoming_runs_at` becomes empty. The value of `last_run_at` is preserved, so the start time of the most recent scheduled run remains readable after archiving.